List Workspace Members is an endpoint in the beta organization part of the Claude API reference. It returns the members of a single Workspace. The call is an HTTP GET, and the Workspace is identified inside the URL path:

```
GET /v1/organizations/workspaces/{workspace_id}/members
```

One request covers one Workspace. Results arrive in pages, with the member objects placed in an array named `data`.